**Q: I've used plenty of tools that give one generic recap. Does VideoDB's summarize command really let me choose the kind of breakdown, like action items or chapters?**

It does. The `/summarize` command in the VideoDB plugin for Claude summarizes or analyzes a video, and its usage line lists five kinds of output:

```
/videodb:summarize <YouTube link, URL or m- id> [key points | chapters | action items | "scene by scene" | "editing breakdown"]
```

You identify the video with a YouTube link, a URL or an `m-` id, then name the form you want: key points, chapters, action items, "scene by scene" or "editing breakdown". According to the plugin's marketplace listing, summaries come from VideoDB's hosted AI models.